A modeling specialist has agreed to send a workbook along with this quarter's results note and needs to decide what goes in it. The earnings-analysis skill in Anthropic's anthropics/financial-services repository lists four components for an XLS model created for an earnings update:

- a quarterly model tab
- updated annual projections
- a revised DCF
- an updated comps analysis, meaning the comparison with comparable companies

The list applies only when an XLS is being created, since the skill treats the spreadsheet as optional for earnings updates and the DOCX report as the primary deliverable. Once she chooses to build it, she can check the workbook against these four items in Step 14 of the workflow. A file with only the quarterly tab would be missing the annual projections, the DCF and the comps.